**Example pull request filter combinations**

Pull request filters on a Claude Code cloud scheduled task's GitHub trigger (scheduled tasks were formerly routines and are in research preview) can be combined for specific jobs. An auth module review uses base branch `main` with head branch contains `auth-provider`, sending authentication PRs to a focused reviewer. A drafts-only setup uses is draft `true`, running the task while the PR is still a draft. A label-gated backport uses labels include `needs-backport`, so a port-to-another-branch task triggers only when a maintainer tags the PR.